**Does everything under `lib/` in the Claude Managed Agents assistant-ui quickstart fall under the repo's root license?**

Not quite: `lib/utils.ts` is the exception. The `components/NOTICE.md` file in `managed-agents/assistant-ui` lists `app/`, `lib/`, `setup/` and `components/tool-uis/` as the quickstart's own code, which follows the license at the root of the anthropics/claude-quickstarts repository. The same notice names `lib/utils.ts` among the third-party components copied in from assistant-ui, which are distributed under the MIT license, copyright (c) 2025 AgentbaseAI Inc. The `components/` directory is split in a similar way: `components/tool-uis/` belongs to the quickstart, while `components/assistant-ui/`, `components/ui/` and `components/icons/` are assistant-ui's MIT-licensed code.